# Worked example: repairing a pasted token in Claude Code

A developer copies a bearer token out of a team chat, assigns it to `ANTHROPIC_AUTH_TOKEN`, and starts Claude Code. The first prompt fails:

```text
Invalid auth token · Fix external auth token · Invalid Authorization header value from ANTHROPIC_AUTH_TOKEN: it contains a line break at character 41 (120 characters on 2 lines).
```

**Step 1: read the description.** The third segment, after the second `·`, explains what is wrong. It names the variable, the kind of character and its position, counted from one. The token is absent from the message, since the description consists only of fixed phrases and character counts.

**Step 2: recognize the cause.** This error usually follows a paste from a document or chat that carried a stray line break or an invisible character. Here the phrase `2 lines` matches a token that picked up a line break.

**Step 3: set the variable again.** The developer re-sets `ANTHROPIC_AUTH_TOKEN` and retypes the characters around position 41 by hand. Pasting from the same chat message again is the step to avoid, because that is where the bad character came from.

**Step 4: confirm.** Running `/status` in Claude Code shows which credential source is active.

**A variation.** Suppose the paste had carried some other character. Claude Code names the offender only when it is a well-known invisible or typographic character, such as a byte-order mark, a zero-width space or a curly quote. It reports anything else as `a non-ASCII character`. The repair is the same: go to the reported position and retype the characters around it.